In mid-2024, a developer named Wei was adding a live help widget to an online shop, and shoppers were leaving while they waited for replies. He had picked a Claude model without listing what the widget needed. The advice recorded in the evaluation of the Claude Cookbook guide "Retrieval augmented generation" (July 2, 2024) was to choose a model that balances speed and output quality for the specific requirements. At that time Claude 3 Haiku had the fastest comparative latency, meaning the shortest response delay among the Claude models compared. That made it a natural candidate for Wei's widget. Speed was only one side of the balance, so he also had to confirm that Claude 3 Haiku's answers were good enough for his shoppers' questions. The latency ranking dates from July 2024.